A marketing lead at a financial institution wants to share customer account details with an outside company for a promotional campaign, and asks in-house counsel which rules come into play.

Counsel runs the proposal through the use-case-triage skill in the privacy-legal plugin of Anthropic's claude-for-legal repository. One of its federal overlay questions, asked before regime-specific research, is whether the processing touches financial account data or "nonpublic personal information" (NPI) about consumers. According to the skill, that category falls under GLBA / Reg P, which applies to financial institutions and their non-affiliated third parties.

The skill describes GLBA / Reg P as imposing substantive restrictions on sharing NPI for marketing, separate from and on top of any state privacy-law exemption. If the answer is yes, Claude is told to research and cite the specific provision before continuing, and the result is a draft for attorney review.